When a requested model declines a request for policy reasons, the Claude API's beta Messages API can retry it on the server with one or more substitute models. The retry is opt-in, so a caller has to ask for it in the `/v1/messages` request. The caller supplies either an array of `BetaFallbackParam` entries or the string `"default"` as the value of the `fallbacks` parameter, whose type is named `BetaFallbacksParam`.

```json
{
  "fallbacks": "default"
}
```